Claude Fable 5.1, a model with preserved thinking on the Claude API, often answers a short turn with no thinking block at all when it runs at its default effort. This matters when testing preserved thinking, the check that replayed thinking blocks still match the conversation that produced them. A test slice, or sample of captured conversations, built from short exchanges with Claude Fable 5.1 can contain no thinking anywhere and so exercise nothing.